The quick prompt-cache health check for a Claude API app consists of three tests. First, cache breakpoints are set. Second, the cached prefix, the leading part of the prompt that is meant to be reused, contains no dynamic content. Third, the usage field `cache_read_input_tokens` is nonzero in responses. In a cost-reduction search this check runs first and is repeated after every model or effort decision.